**Two Azure refusals that call for different moves**

A brewery chain uses Claude for an in-house shift-scheduling tool and has two Azure subscriptions to connect. Both pass the access check, neither gets linked, and each shows a different message.

In Claude Platform's Verification Portal, an Azure subscription that verifies without linking needs no change to its Azure setup. The message decides the next step:

| Message | Action |
| --- | --- |
| “Claude usage in this subscription is already linked somewhere else” | Link the subscription one more time. Contact the Anthropic account team if the same message returns. |
| “This subscription couldn’t be linked” | Contact the Anthropic account team and supply the subscription ID. |

Only the first message earns a retry. That retry doesn't apply to a company whose own customers use Claude through its product, which should go to the account team without linking again.